Maria runs IT for a regional logistics firm, and her director has just asked her to roll out Claude Enterprise across the company. She has a spreadsheet of half-made choices and no sense of which ones matter most or how to write them down for anyone else.

The Claude Academy course "Deploying Claude Enterprise with Confidence: The five decisions that shape your rollout" fits her position. It is about making the configuration decisions that shape how Claude works for an organization and recording them in a rollout plan that the learner keeps. Maria would work through five decisions, which are Structure & Identity, Access, Governance, Spend, and Visibility. As she goes, she records each choice in the course's work-along companion, and that companion becomes her rollout plan.